Claude Science, a beta feature for Pro, Max, Ultra, Team and Enterprise plans, helps a researcher decide what to test next. The researcher talks through results with Claude, which checks papers and scientific databases, proposes hypotheses for the researcher to refine, and designs the experiments with them. Claude can also review the literature and draft the manuscript.